A running copy of Claude Desktop on Windows may go on connecting SSH remote sessions through the previous per-user OpenSSH client after an administrator edits or deletes its path, and quitting and reopening the app is the remedy. Upgrades of a client whose folder name includes a version number call for extra care: machine policy and the bootstrap response must be updated together each time. The setting to update in both places is `sshClientPath`.